**Q: I cloned a repo, ran `claude mcp list`, and its servers show `⏸ Pending approval` even though the repo's committed settings approve them. Why?**

You are seeing a security fix from Claude Code 2.1.196. A repository can define MCP servers in `.mcp.json` and also commit a `.claude/settings.json` that approves those same servers, in effect approving itself. Since 2.1.196, these two commands no longer spawn servers that were self-approved that way:

```bash
claude mcp list
claude mcp get
```

Untrusted workspaces show `⏸ Pending approval` instead, which is the status that appeared for your freshly cloned repository.